**Q: Once I hit "Approve plan" in Claude in Chrome, have I handed over free rein? Could it wander to other sites or download things?**

Approval is narrower than that. In the classic side panel's "Manually approve" mode, the plan lists the websites Claude may access and the approach it will follow. After you approve it, Claude acts independently, but only within those parameters.

Three limits stay in place. Claude uses only the websites listed in the plan, so you have to manually approve any request for an additional site. It won't deviate from the stated plan without requesting your permission first. It also still checks with you before sensitive actions, such as downloading a file or entering sensitive information into a page.